Empty objects returned by Claude structured outputs are fixed in the JSON schema. If you know the keys that the field should contain, list them. If you don't know them, use an array for that field. This Python fragment lists the keys of a field that holds package dimensions:

```python
dimensions = {
    "type": "object",
    "properties": {
        "width": {"type": "string"},
        "height": {"type": "string"},
    },
    "required": ["width", "height"],
    "additionalProperties": False,
}
```